**New to status reports. If nothing is on fire, do I just mark the project Green? I'm using the stakeholder-update skill from Anthropic's product-management plugin.**

Not automatically. The skill reports status with three colors, Green, Yellow and Red, and it warns specifically against treating Green as a default. Green, labeled On Track, is meant for cases where things are genuinely going well. The skill describes that as work progressing as planned, with no significant risks or blockers, and on track to meet its commitments and deadlines. A project that is moving slower than planned, or where a risk has materialized, fits the skill's Yellow (At Risk) description instead.